**Q: I keep seeing Optiver mentioned as a Claude customer. Who are they?**

Optiver is a global trading firm driven by technology and research. It was founded in 1986 on the floor of the European Options Exchange in Amsterdam, and it provides liquidity across more than 100 exchanges using its own capital. Anthropic's customer case study on the firm says Optiver has 2,000 people writing code across engineering, trading and research in APAC, the US and EMEA. Those people develop the models, systems and strategies behind more than 10 million trades a day. The product featured in the case study is Claude Code, and Optiver's teams build with Claude on work ranging from exchange connectivity to backtest optimization.